A host that looks for PDF content in a separate `user` message following the tool result is using the layout from before release 0.3.243 of the Claude Agent SDK for TypeScript. That release placed the content within the `tool_result` itself. It arrives there as a `document` block, or as page `image` blocks when the call is a `pages` read. The tool affected by this change is the Read tool.